Because job titles vary enormously from one trade to another, a contact search should start from what the owner's existing contacts are actually called and look for those titles. That advice comes from the sourcing guide of lead-finder, a skill in Anthropic's Small Business plugin, which has Claude search for people by title instead of by name. Its list of decision-maker titles for SMB targets is owner, president, general manager, operations manager, and facilities manager.